**Matching AWS tokens on more than the role ARN**

*I thought Claude API federation rules could only look at subject and audience. We'd like to key off our AWS organization or the tags we send. Are we out of luck?*

You have more to work with than those two values. A token from the AWS STS `GetWebIdentityToken` API also carries a claim named `https://sts.amazonaws.com/`. Inside it are `aws_account`, `org_id`, `principal_id`, and any `request_tags` that you passed. An Anthropic federation rule for Workload Identity Federation (WIF) can match on those values through a `condition` written in Common Expression Language (CEL). That gives finer control over which AWS tokens the rule accepts, and it covers both of your cases: `org_id` for the organization and `request_tags` for the tags.